**Does a customer-managed encryption key change what Claude Tag writes to the Activity Feed? I'm sizing up how much detail my dashboard can show.**

Yes, the events get thinner. If your organization uses a customer-managed encryption key, or couldn't be checked for one, expect the following:

* Credential events and rule events (rules cover domain entries and a credential's hosts and paths) keep their IDs. Fields such as `updated_fields`, `hosts`, and `methods` are empty, whatever changed.
* The Bundle event `ccr_agent_proxy_profile_updated` sets `plugin_ids_incomplete` to `true`, and both `plugin_ids_added` and `plugin_ids_removed` can be empty.

Your dashboard can still show which credential or domain entry was touched, because IDs such as `credential_id` and `rule_id` remain. The Claude Tag API is in beta for Claude Enterprise organizations only.